**`MissingMethodException` after upgrading to Anthropic C# SDK 13.25.0**

A `MissingMethodException` thrown while a library reads `StopDetails` on a beta message points to a library that was compiled against a version of the Anthropic C# SDK older than 13.25.0. Rebuilding that library against the newer version is the fix. The cause is a type change in the 2026-12-22 release, which made the property return a union, meaning a value that can be one of several types. Refusal fields are therefore read only after confirming which type is present. The union is named `BetaStopDetails`.